**Steps to run an agent container under gVisor with Docker?**

*Claude Code agent image, Docker host. What do I configure?*

Three steps work for a Claude Code or Agent SDK agent container. First, install the `runsc` runtime, which is how Docker uses gVisor, the layer that intercepts system calls in userspace before they reach the host kernel. Second, register the runtime in the Docker daemon's configuration, `/etc/docker/daemon.json`:

```json
{
  "runtimes": {
    "runsc": {
      "path": "/usr/local/bin/runsc"
    }
  }
}
```

Third, select that runtime when you start the container:

```bash
docker run --runtime=runsc agent-image
```

Here `agent-image` stands for the image that holds your agent. The name passed to `--runtime` is the same `runsc` key registered under `runtimes`.